A researcher working in Claude may want to see only randomized controlled trials, meta-analyses, or systematic reviews among the papers returned for a question. Narrowing by study design in this way is a listed capability of Consensus, a research connector in the Claude marketplace. Results can also be restricted by the year of publication, by field of study, or to human studies.